**I'm new to Tabs and was skimming what its Claude connector offers. Besides contracts and invoices, does it have anything for who we sell to and what we sell?**

It has tools for both. On the customer side, the Tabs MCP connector (the Model Context Protocol connector in the Claude marketplace) lists `customers_get`, `customers_list` and `customers_contacts_list`. Merchants are covered by `list_merchants` and `merchants_info_get`. Watch the spelling of `list_merchants`, which puts the verb first while the other tool names begin with the noun. For what you sell, there are two pairs: `products_get` and `products_list` for products, and `items_get` and `items_list` for items.